**Q: Odd one: I fetched the same local session a few weeks apart and its `created_at` is now later than it was. I thought that was the fixed start time?**

It can move. On a Claude Compliance API local session, `created_at` is the timestamp (RFC 3339, UTC) of the first *retained* inference call, which is not necessarily the first call ever made.

When a session's activity spans the retention boundary of its child organization (the organization the session belongs to), calls older than that boundary are no longer reflected. `created_at` then shows the earliest call that remains. The value is always the time of a real retained call, strictly after the boundary, and never the boundary itself.